**Q: My worktree-isolated Claude Code session keeps refusing shell commands with "computed at runtime" in the message, even though they don't obviously touch the main checkout. What's going on?**

You are likely on an older build. Before Claude Code v2.1.345, the worktree isolation checks also refused a command when Claude Code couldn't tell from the command's text where git would run. Look for any of these in the refusal message:

- `verify`
- `verified`
- `computed at runtime`
- `hands text naming git to a shell`

If one of them appears, update Claude Code to v2.1.345 or later. The update doesn't remove the other refusals: commands that would run in the main checkout, and Bash or Monitor commands that point git there, are still blocked in an isolated session.